**Q: TRES ERP sync reports: what does the analyzer flag?**

The tres-report-analyzer skill in the TRES Finance plugin for Claude Code covers two ERP reports, Pre-Sync and Post-Sync. For these XLSX exports it looks at the configuration status breakdown, meaning how many entries are ready versus misconfigured. It checks for missing account mappings, reviews failed syncs and the patterns in their errors, and runs a debit/credit balance check. The skill recognizes ERP Pre-Sync by a `Chart of Accounts Summary` tab plus `raw_data` with Configuration Status, and ERP Post-Sync by a single `raw_data` tab of about 8 columns including Sync Status.